**Before our next maintenance window: are there cases where session storage in self-hosted Claude Managed Agents on Kubernetes lasts longer, or shorter, than I'd expect?**

There's one of each.

Longer: check the reclaim policy of your storage class. If it is `Retain`, the disk behind a session's `/workspace` volume and the files on it outlast any deletion. Even uninstalling leaves them in place.

Shorter: some earlier releases keep the volumes of sessions that were deleted. If you run one of those and have been treating the leftover volumes as a place to recover files, the upgrade ends that, because it permanently deletes them. Copy out any files that you need first, and only then upgrade.